An office manager at a small recruiting agency, Tomasz has to explain to his director why the team might connect an e-signature service to Claude. His own list of complaints is short: offers sit unsigned, nobody knows which ones are pending, the same documents get rewritten, and finished copies end up scattered.

The Claude marketplace listing for the Lumin plugin names four uses, and they line up with those complaints. According to the listing, the plugin is useful for getting contracts signed faster, keeping track of agreements that are still waiting on signatures, reusing standard templates without starting from scratch, and keeping signed records organized. The listing pairs these claims with things Claude can do once Lumin is connected, such as sending reminders, checking who has signed, generating documents from Lumin templates and downloading signed copies. Tomasz can present them as the listing's stated benefits.